Claude Design draws on the surrounding conversation when a user asks for a design partway through one. Claude builds from the files and analysis already in that conversation, and it references the user's memory, projects, and skills. Connectors and web search work as well, whenever the design depends on outside information. Anthropic product designer Nate Parrott described this on July 24, 2026, under his advice to "Give Claude your real context."